Cache-read pricing on the Claude API applies to input served from the prompt cache, and it is a small fraction of the base input price. The fraction is set per model, so no single figure holds for all of them. To estimate what prompt caching would save, take the spend on shared, byte-stable input and re-bill it at the rate the Pricing page lists for the specific model the workload runs on.